"Find your bottleneck" is Step 2 of Anthropic's article "The path to an AI-native SDLC." It should end with one identified bottleneck that has an owner and a baseline. The team maps the path from idea to production for the work it produces and gathers data from the last one to three months at each stage. It then identifies the stage with the longest wait and makes sure that stage has a willing owner with time reserved each week.